**Per-user installation of MCP Bundles**

Per-user installation is how an MCP Bundle (`.mcpb`) is set up in Claude Desktop: each user installs the bundle separately on their own system. An MCP Bundle is a zip archive containing a local MCP server and a `manifest.json`, and the server it installs runs on the user's own machine.